Semester and Handbook path are two entries in the practice profile, the CLAUDE.md clinic configuration written by the legal-clinic plugin's `cold-start-interview` skill in anthropics/claude-for-legal. Semester records when students turn over. That timing tells `/ramp`, the student onboarding command, when it will be needed, and tells `/semester-handoff`, which builds per-case transition memos for the incoming cohort, when it will be triggered. Handbook path records where the ingested clinic handbook lives, so that `/ramp` can read it.